**A current customer is moving onto EFS: reuse or create?**

Reuse. Picture an end customer, Example Co, for whom the platform already holds a user profile, the record whose ID accompanies every Claude request sent for that customer. When Example Co is onboarded, the platform doesn't make a second profile. It takes the one on file and marks it as eligible. This is one of the special onboarding cases for Enterprise Frontier Safeguards (EFS), which is in beta (Google Cloud calls it Preview), on Claude Models on Google Cloud (Google managed).